A travel-itinerary agent removes an outdated note about a client's seating preference. A few tool calls later the file is back, with slightly different wording, and the developer suspects a bug in the cleanup logic.

The reappearance is expected in Claude Managed Agents (beta) self-hosted sandboxes when someone updated that note in the meantime. The note is a memory in a memory store, which the worker process downloads as files and syncs. For a store attached with `access: "read_write"`, a deletion counts as a change. If a memory changed in the store and was deleted in the sandbox since the previous sync, the worker writes the store's version back to the sandbox at the next sync. The agent's deletion is lost even though its tool call succeeded. Nothing notifies the agent, and a warning in the worker's log is the only trace.